An app that needs to list the users of Zoom Phone has two granular OAuth scopes available for that call, one ending in `:admin` and one ending in `:master`. They are `phone:read:list_users:admin` and `phone:read:list_users:master`. The granular scopes reference in the partner-built Zoom plugin of Anthropic's knowledge-work-plugins repository shows no variant of this scope without a suffix.